`GoogleCloudClientOptions.GoogleCredential` is the C# name of the option that hands a Google credentials object to the SDK client for Claude Models on Google Cloud (Anthropic managed) at creation. The option's base name is `credentials`. Other languages spell it as follows:

* TypeScript: `googleAuth`
* Java: `.googleCredentials()`
* PHP: `googleCredentials`
* Ruby: `google_credentials`
* Rust: `.auth(credentials)`

The Go SDK doesn't have this option.